Cutting costs is this quarter's goal for a gardening-calendar service, which plans to continue all open conversations on Claude Haiku 5.5. Some began on Claude Opus 4.8, others on Claude Opus 5.5 or Claude Fable 5.1.

The outcome depends on which model produced each thinking block, the stored reasoning replayed with the history. Claude Haiku 5.5 reads blocks from Claude Sonnet 5, Claude Opus 4.8, Claude Haiku 4.5 and earlier models, so the Claude Opus 4.8 threads keep their reasoning.

A move from Claude Opus 5, Claude Opus 5.5, Claude Sonnet 5.5 or any Claude Fable or Claude Mythos model is a downgrade. The API leaves those blocks out of the request with reason `model_binding_mismatch` and returns 200 in both `prefix_mismatch_behavior` modes, `"error"` and `"drop_block"`. Setting `"error"` will not expose the loss, so the service should sort threads by producing model first.